**I'm passing the `whe_...` ID from a Claude Managed Agents webhook to my session lookup. Wrong one?**

Yes. Each payload holds two IDs. The top-level `id` (`whe_...`) names the event itself. The resource to fetch is in `data.id`, for example `sesn_...` for a session. All Managed Agents (beta) webhook events share this shape:

```json
{
  "type": "event",
  "id": "whe_9d5c1f7e...",
  "created_at": "2026-03-18T14:05:22Z",
  "data": {
    "type": "session.status_idled",
    "id": "sesn_01XYZ...",
    "organization_id": "8a3d2f1e-...",
    "workspace_id": "c7b0e4d9-..."
  }
}
```

The `type` field is doubled in the same way. At the top level it reads `"event"`, so switch on `data.type` to find out what happened. The organization and workspace IDs sit inside `data` too.